**Q: What goes in the managed settings file for org-wide Claude Code telemetry, per the ROI guide?**

The example `managed-settings.json` in the Claude Code ROI guide (`anthropics/claude-code-monitoring-guide`) has two top-level blocks:

```json
{
  "telemetry": {
    "enabled": true,
    "endpoint": "https://your-otel-collector.company.com:4317",
    "headers": {
      "Authorization": "Bearer ${OTEL_TOKEN}"
    }
  },
  "exporters": {
    "metrics": "otlp",
    "logs": "otlp"
  }
}
```

The `telemetry` block turns telemetry on with `"enabled": true`, points `endpoint` at the organization's OTel (OpenTelemetry) collector on port 4317, and supplies an `Authorization` header with the value `Bearer ${OTEL_TOKEN}`. The endpoint URL is a placeholder for your own collector's address. The `exporters` block sets both `metrics` and `logs` to `"otlp"`.